**Q: I'm new to this, so let me check my understanding. With Claude's MCP tunnels, an agent can get to our internal systems, but the services themselves stay inside the company's boundary. Do I have that right?**

Yes, that matches Anthropic's description. In the Claude changelog entry of May 19, 2026, Anthropic said that MCP tunnels let agents "reach internal systems while those services stay within your enterprise boundary." The tunnels connect Claude to MCP servers inside your private network, and they do so without opening inbound ports or exposing services to the public internet. Anthropic released MCP tunnels as a research preview, labeled Beta, for API accounts, and access has to be requested.